**Q: Can I limit which kinds of subagents my Claude Code coordinator agent is allowed to start? And will that limit hold everywhere?**

Yes to the first, no to the second. Put `Agent(agent_type)` in the agent's `tools` field, listing the permitted types in parentheses:

```yaml
---
name: coordinator
description: Coordinates work across specialized agents
tools: Agent(worker, researcher), Read, Bash
---
```

When you launch this agent as the main thread with `claude --agent`, it can spawn only `worker` and `researcher` subagents through the Agent tool. The list has no effect if `coordinator` itself runs as a subagent: Claude Code ignores it in that case, and the agent can spawn subagents until it reaches the depth limit.